**The Sign in tab for MCP servers in Claude Tag**

The **Sign in** tab connects a custom MCP server to Claude Tag through a single admin login, after which Claude acts as that account. The admin clicks the sign-in button and uses an account made for Claude, such as a service account. That account needs access to the MCP server and doesn't need access to Claude. The sign-in has to be finished in the same browser where it was started.